When one Claude Code hook should react to more than one tool, there are two ways to express it. Pipe alternation works in the `matcher` field, which narrows the tool names that a tool event fires on, so a single string can name both file-changing tools:

```json
"matcher": "Edit|Write"
```

If arguments also matter, such as limiting the hook to `.ts` files, the filtering moves to the handler's `if` field. There you write one handler per tool, for instance a handler with `"Write(*.ts)"` alongside another with `"Edit(*.ts)"`.